**My understanding is that outsourcing to a vendor leaves us as the controller, so triage still applies. Does the claude-for-legal privacy skill see it that way?**

Yes, that matches its position. Responding to the claim "the vendor handles all the privacy", the use-case-triage skill in the privacy-legal plugin of Anthropic's claude-for-legal repository separates the two roles. The vendor handles the infrastructure, while your company is still the controller, the party determining the purposes of the processing. Two consequences follow if personal data flows to the vendor. A DPA (data processing agreement) is required, and triage, the check on whether a Privacy Impact Assessment is needed, still applies to the purpose of the processing.